**Security review says our Claude API key lives too long. Can I shorten its expiry in place?**

No. A Developer API key's expiration is set once, when you create the key on the API keys page of the Claude Console (`platform.claude.com/keys/api-keys`), and it can't be moved earlier or later after that. To get a shorter lifetime, create a new key and switch your code to it.

These are the choices at creation:

- A preset of 3 hours, 1 day, 7 days, or 30 days
- A custom date and time
- **Never**, meant for keys you hold in a secrets manager and rotate yourself

If your organization has a maximum expiration policy, presets and custom dates are held to that maximum, and **Never** doesn't appear.